Suppose a customer of a platform built on the Claude API asks to use the Cyber Verification Program, or another Anthropic program, through that platform. The organization running the platform responds by sending this end customer a link, one of the tasks that go with user profiles, the feature that distinguishes each end customer's traffic. The link leads to the Verification Portal.